**Questions About Access and Scope in the Bird Plugin for Claude**

*Why would Claude need a plugin like Bird?*
Bird's answer, given in its Claude marketplace listing, is that any AI agent eventually must reach a person. Its examples are checking a sign-up, confirming an order, chasing an invoice, answering an inbox and placing a call.

*How much of Bird can Claude use?*
According to Bird, anything the user's account is able to do. The plugin's tools are generated from Bird's live API, which is also the surface behind Bird's dashboard.

*Will the tool list go out of date?*
Bird says it will not. Since the tools come from the live API, the list that a client shows is always the current one, and it expands as Bird does.

*Is an API key required?*
No key has to be pasted. Users sign in with Bird when they connect, which also means that no secret sits in a config file.

*Can Claude do more than the person who connected it?*
Claude is granted only the permissions that the user already holds. The user can revoke those permissions from their Bird profile.

*Does anything work without a Bird account?*
Three things do, even before connecting. Claude can search Bird's docs, analyze email headers and DMARC reports, and grade the live email authentication of any domain.